**Q: How is the cost of capital tab laid out in the dcf-model skill's workbook?**

Anthropic's dcf-model skill (model-builder plugin, financial-services repository on GitHub) gives Claude a template for the WACC sheet, which calculates the weighted average cost of capital. The template has four blocks, in this order:

1. **Cost of equity**, whose inputs are the risk-free rate (10-year Treasury), beta (5-year monthly) and the equity risk premium.
2. **Cost of debt**, with the credit rating, pre-tax cost of debt, tax rate and after-tax cost of debt.
3. **Capital structure**, covering share price, shares outstanding, market capitalization, total debt, cash, net debt and enterprise value.
4. **WACC calculation**, with rows for equity and debt and columns for weight, cost and contribution.

A last row reports the weighted average cost of capital.